**Go to Previous Prompt and Go to Next Prompt**

**Go to Previous Prompt** and **Go to Next Prompt** are Claude Code VS Code extension commands that scroll the conversation to your previous or next prompt. Their shortcuts are `Cmd+Option+Up` and `Cmd+Option+Down` on Mac, and `Ctrl+Alt+Up` and `Ctrl+Alt+Down` on Windows and Linux; Claude must be focused for them to work. Both commands require Claude Code v2.1.339 or later with the **New Look** setting on, the setting that changes the design of the chat panel and sessions list.